A backend engineer has Claude Code send hook events to her internal web service. She once put a length header into the hook's configuration by hand, and after an update the value she set no longer shows up in the requests.

Claude Code 2.1.326 made this deliberate. HTTP hooks now ignore two headers when they appear in the hook's `headers` setting: `Content-Length` and `Transfer-Encoding`. The length of the request is taken from its body instead of from anything she configured.

She has nothing to set for this to work. Either header can come out of her `headers` setting, since in 2.1.326 a value there for `Content-Length` or `Transfer-Encoding` has no effect on what the hook sends.